Cached routes make a hiking-trip planner's elevation tool finish almost instantly on some days. The code always queues a "working on it" answer first, so the next answer can land in the history before Claude has said anything. Those requests fail with `each tool_use must have a single result`, a 400 from the Messages API.

With async tools, "working on it" is the call's first running result (`status: "running"`), and a second result can't follow it without a response from Claude in between. What to do turns on the newer result. If it is final, as with a finished elevation profile, it replaces both, and the running result disappears from `messages`. If it is running too, such as "half of the trail processed", the first result stays, the newer one is removed, and its output is sent after Claude's next response.